**Q: Got an email that reads like a price haggle, but there's a line tacked on about wanting the first article sooner. How should Claude handle that kind of mixed ask?**

A: The Claude for Manufacturing `quote-build` skill tells Claude to separate the two. It warns that customers frequently bundle a scope change into what sounds like a price negotiation, with the example *"Can you do $3.80? And we'd need the first article two weeks earlier."* Claude prices the scope change as a scope change and shows it as its own line in the revision. The estimator then decides whether it counts as a concession or a new requirement. The skill's stated reason is that a scope change absorbed silently into a price negotiation "is how margin disappears without anyone being able to point at where."